**Writing our design doc: can I state that expired Claude files are deleted?**

*I'm describing how our Java service handles uploads to the Claude Files API. My draft says "files are removed when the expiry passes." Accurate?*

Don't write that yet. Setting an expiry with `expiresInSeconds` is not a guaranteed-deletion control. Before you rely on it for data handling, read "File expiration" at `https://platform.claude.com/docs/en/build-with-claude/files.md`.

Your draft can accurately say three things. The expiry is a whole number of seconds between 3,600 and 7,776,000, counted from the upload. It can't be changed after the upload. A message that references an expired file fails. The Java SDK also offers a separate `client.files().delete(String fileId)` method, available with no beta header on SDK 2.56.0 or later.